**Which address does the MCP Inspector web UI listen on? I figured `HOST=0.0.0.0` would be enough to open it up to other machines.**

Out of the box, the MCP Inspector's web backend binds to `127.0.0.1` and serves the web UI on port `6274`. `HOST` changes the bind host, and `CLIENT_PORT` changes the UI port.

A wildcard host takes one more step. Binding `0.0.0.0`, `::` or any equivalent spelling requires that you also opt in with `DANGEROUSLY_BIND_ALL_INTERFACES`, so `HOST=0.0.0.0` alone is not sufficient.

When you do opt in, leave the token check on. `DANGEROUSLY_BIND_ALL_INTERFACES` must never be paired with `DANGEROUSLY_OMIT_AUTH`, which disables the `/api/*` token check, because whoever can reach the backend can drive it, and it spawns processes and holds OAuth tokens.